`references/differentiation-json.md` is a reference file of the k12-lesson-differentiation skill in Anthropic's anthropics/k12-teacher-skills repository. Its "Word path only" part explains how the renderer reads headings, tables, writing space and print-safety. The skill tells Claude to read that part before rendering Word documents and to adjust `differentiation.json`, the input file that has already been written by then, if an adjustment is needed. The document templates in the subject file apply on the Word path as written.